A podcast platform shows editors how large a transcript is before they send it to Claude for show notes. The C# developer currently divides the character count by a constant and labels the result an estimate, which nobody on the team trusts.

The Claude API offers token counting for this purpose. In the C# SDK, `client.Messages.CountTokens` takes a `MessageCountTokensParams` with the model and the messages, and it returns a `MessageTokensCount`. The number is in its `InputTokens` property, read as a `long`.

```csharp
MessageTokensCount result = await client.Messages.CountTokens(new MessageCountTokensParams {
    Model = "claude-opus-5-6",
    Messages = [new UserMessageParam { Content = "Hello" }],
});
long tokens = result.InputTokens;
```

For the podcast tool, the transcript text replaces `"Hello"` as the `Content`, and `tokens` is the value displayed to the editor.